An IT director notices that staff have been trying out AI tools on their own initiative, and she is unsure whether to read that as a problem or a signal.

Joe Tustin, Cyera's Principal Technologist for Applied AI, addressed the topic under the name shadow AI in a Q&A on claude.com about Cyera's Claude rollout. His practical advice was short: "If you're worried about shadow AI, create a sandbox environment to test in."

He also gave his own view of what it indicates. Tustin said he doesn't think shadow AI is a bad metric, because it shows that a company has innovative employees who see the possibilities in front of them. In the same Q&A, Steve Klementowski, Cyera's VP of AI, recalled that Claude Code started to leak into non-R&D teams, who saw its promise and were asking for it.